"Is there any data showing that the larger model can cost less?" asks a skeptical reviewer on a team building a code-migration agent with the Claude API.

One measured program supplies it. There the top tier at low effort drew a per-run cost of about 0.8× the mid tier at medium effort on one draw, and about 1.5× on another, and it solved more cases both times. The mid tier's cell (one model at one effort level) was drawn only once. Adjacent tiers' cost bands therefore overlap.

The evidence has a limit worth stating to the reviewer. It shows the hazard but is not an observed miss: in that program the mid tier's cell also failed the quality floor, so even a sweep starting from the bottom would have escalated. The team should re-measure both cells on its own eval.